Claude Fable 5.2 is an Anthropic model built for demanding reasoning and long-horizon agentic work, meaning tasks in which the model keeps working over many steps toward a goal. Three uses are typical of it: agent sessions that run for hours, deep research that proceeds through multiple steps, and analysis carried all the way to a finished deliverable such as a document, a spreadsheet, or a deck. On the Claude API, its model ID is `claude-fable-5-2`.